An operations director at a logistics firm is setting up an employment-law assistant and notices that the first questions are about him, not about hiring or firing. He worries that a wrong answer will lock him out of features.

These questions are Part 0 of the cold-start-interview skill, the first-run setup of the employment-legal plugin in Anthropic's claude-for-legal repository. Part 0 is titled "Who's using this, and what's connected". It consists of three quick questions that come before the employment specifics: who uses the plugin day to day, what practice setting they work in, and which connectors are working.

The skill says these questions "shape how the plugin works, not what it can do." His answers change things such as the header on documents and how escalation is phrased. The interview then goes on to the states and countries where he has employees.